**Do the rules change when a user speaks to Claude instead of typing?**

They do not. A request made aloud falls under Anthropic's usage policy in full, and the standard model misuse detection and enforcement systems are actively monitoring the interaction. Moving a conversation from the keyboard to the microphone does not take it outside that oversight. Full enforcement of the policy is one of the safety measures of Claude voice mode, which is available in beta on Claude Mobile, Claude Desktop, and the web.